The finance controller of a regional grocery chain asks Bogdan, the Claude Enterprise administrator, for company-wide limits: one costly model removed for everybody, and a maximum on how hard the remaining models work per reply, with no department able to exceed it.

Organization-wide model controls in Claude Enterprise do both. Each model can be turned on or off for everyone, except that Haiku models are always available and can't be turned off. Each model can also carry an effort cap. Effort is how much work the model puts into a response, and higher effort costs more tokens.

Bogdan turns the costly model off and sets an effort cap on each model that remains. An organization cap applies to every member, and no custom role can allow more than that model's cap, so roles can only narrow the limits further.